An internal MCP server with no inbound port open can still receive requests from Anthropic if your side dials out first and the requests travel back over that link. On Claude Platform, the feature that works this way is called MCP tunnels. Because it is a research preview, trying it starts with an access request through the form at https://claude.com/form/mcp-tunnels. If you are working in Claude Enterprise instead, look for the separate material on MCP tunnels in Claude Enterprise.